**The plan printed, but nothing changed**

In a shell with no terminal attached, a Managed Agents sync shows what it would do and then stops. Coding agents meet this case, and the approval to continue belongs to the user. The plan deserves a full read, since it reaches past the named files to every resource already tracked in the lock file, `claude-lock.json`. Preview it first:

```sh
ant apply --dry-run -v agents/summarizer.md environments/cloud.yaml
```

After the user says to go ahead, the Anthropic CLI's `ant apply` makes the changes when run with `--yes`.